`api_key_id`, `workspace_id` and `service_tier` filters behave differently for Claude Enterprise organizations in the Usage and Cost Analytics API (beta). A filter on any of the three matches nothing there, and the API returns no error to say so. This is separate from endpoint support: every filter works on both `/v1/organizations/analytics/usage` and `/v1/organizations/analytics/cost`. An Enterprise query that uses one of these three filters comes back empty whatever the actual spend was.